A technical writer needs two things from the company wiki: the reasoning behind the API migration schedule, and any page containing the precise words "API migration timeline". The search-strategy skill in Anthropic's enterprise-search plugin gives a different query form for each when searching ~~knowledge base, its placeholder for the connected wiki.

For conceptual queries like the first, it uses semantic search with a `descriptive_query`:

```
descriptive_query: "API migration timeline and decision rationale"
```

For exact terms, it uses keyword search with a `query`. To match an exact phrase, the terms are wrapped in escaped quotation marks inside the query string:

```
query: "API migration"
query: "\"API migration timeline\""  (exact phrase)
```

The writer's first need is served by the descriptive form, and the second by the escaped-quote form.